**One of my Managed Agents subagents needs approval to run a tool. Do I have to open a stream for every subagent to catch that?**

No. In a Claude Managed Agents (beta) multiagent session, each agent works in its own session thread, but requests that need your client also reach the primary thread. The primary thread is the session-level event stream at `/v1/sessions/{session_id}/events/stream`. When a subagent needs permission to run a tool call, or needs the result of a custom tool, the server cross-posts that event to the primary thread. The event's `session_thread_id` field identifies the session thread it came from, so a client watching only the primary stream sees these requests and knows which subagent is asking.